**I'm wary of AI in my studies. Does the AI Fluency for Students reflection leave room for that, or does it assume that I'm all in?**

It leaves room for it, and it asks about your concerns directly. In Claude Academy's AI Fluency for Students course, the self-reflection exercise has an area called AI experience and goals. That area asks what experience you already have with AI tools and what concerns you have about using AI in your studies. It then asks what you hope AI can help you achieve academically and what boundaries you want to set for AI use in your learning. You consider these questions before engaging with AI, along with your academic context and your learning style and challenges.